Cleaning up after a screen share in a Windows app built on the Zoom Video SDK's Canvas API follows a short sequence in the Zoom plugin's guide. Nothing is done for a share action missing from the map of active shares. For one that is tracked, the code fetches its canvas, detaches the window handle `shareWindow_` provided the canvas isn't null, and removes the share action from the map either way:

```cpp
IZoomVideoSDKCanvas* shareCanvas = pShareAction->getShareCanvas();
if (shareCanvas) {
    shareCanvas->unSubscribeWithView(shareWindow_);
}
```

The detaching call is `unSubscribeWithView`.